**Scenario: removing a key and stopping an agent in the `tickets` realm**

A Keycloak realm at `https://keycloak.example.com/realms/tickets` accepts the workload authorization grants that a self-hosted Claude Managed Agents deployment signs. One afternoon the deployment's operator sends the Keycloak administrator two things: a new key set file, and the name of an agent's user that must be stopped.

The administrator handles the key set without delay. During setup, the old set was pasted into the identity provider's **Validating public key** field and imported on the **Keys** tab of the deployment's client, so both copies are replaced. One step remains: opening that client's **Settings** tab and clicking **Save**. An administrator who skips it can leave a removed key working.

Next comes the agent. Keycloak doesn't check `agent_id`, so the realm gives each agent and subagent its own user, and stopping an agent means disabling each user that the operator names. The administrator disables the user. Two minutes later, the operator reports that the agent just completed a tool call. This can happen: a token issued before the user was disabled can work for 5 more minutes. That window doesn't apply when the MCP server introspects the token each time, which requires a second Keycloak client with **Client authentication** on and **Standard Token Exchange** off.

Later, a call from an agent that should still have access fails, and its session's deployment log shows an `answer` of `invalid_client`. The administrator compares the time on Keycloak with the time on the deployment's servers, because the clocks can cause that answer, and `invalid_grant` as well, on a call that must work. The realm needs the difference to be under 30 seconds.